`meeting.rtms_stopped`, `webinar.rtms_stopped` and `session.rtms_stopped` are the webhooks that signal the end of a Zoom RTMS session, according to the partner-built Zoom plugin's RTMS lifecycle guide (anthropics/knowledge-work-plugins). Its handler returns HTTP 200 before anything else, then uses `rtms_stream_id` to close the signaling and media connections and remove them from its tracking maps.

```javascript
const RTMS_STOP_EVENTS = ['meeting.rtms_stopped', 'webinar.rtms_stopped', 'session.rtms_stopped'];

app.post('/webhook', (req, res) => {
  res.status(200).send();
  const { event, payload } = req.body;
  if (RTMS_STOP_EVENTS.includes(event)) {
    const streamId = payload.rtms_stream_id;
    signalingConnections.get(streamId)?.close();
    mediaConnections.get(streamId)?.close();
    signalingConnections.delete(streamId);
    mediaConnections.delete(streamId);
  }
});
```